Extra host preparation comes first on macOS for one feature of self-hosted Claude Managed Agents (beta), even if the machine already has `/bin/bash` and whatever its SDK worker needs. The same feature brings its own requirements on top of the base ones for worker hosts in general. It is memory stores, which hold memories and which the worker copies locally, one directory per store attached to the session.